**Q: I'm writing a Zoom RTMS client without the SDK. What messages do I exchange on the signaling socket to get started?**

A: Three messages are involved, according to the manual WebSocket example in the RTMS skill of the partner-built Zoom plugin (anthropics/knowledge-work-plugins). RTMS uses a signaling WebSocket for control and a separate media WebSocket for data. Your client opens with msg_type 1, `SIGNALING_HAND_SHAKE_REQ`, the initial handshake. The server answers with msg_type 2, `SIGNALING_HAND_SHAKE_RESP`, which carries the media URL. Later, once the media handshake has succeeded, the client returns to the signaling socket and sends msg_type 7, `CLIENT_READY_ACK`, to say it is ready to receive media:

```javascript
signalingWs.send(JSON.stringify({
  msg_type: 7,              // CLIENT_READY_ACK
  rtms_stream_id: streamId
}));
```